**Q: My Claude Code mod saves a counter with `$.store.set`, but in a cloud session `$.store.get('count')` comes back `undefined`. Is it broken?**

No. `$.store` is a mod's key-value store, and in an Anthropic-hosted cloud environment Claude Code keeps it on the VM that runs the session. If your mod wrote a key only on some other machine or some other VM, this VM has no copy of it, so the `get` resolves to `undefined`. Plan for that by attaching a fallback to every stored value you read:

```javascript
const saved = (await $.store.get('count')) ?? 0
```

The `??` operator supplies `0` whenever the key is absent, so your code has a usable number to work with.